**Claude Approvals titles for a refused default-branch policy file**

**Default branch policy file cannot be used**, **Default branch policy file must be version 1** and **Default branch policy file is too large** point to the root policy file on the default branch. **A policy file cannot be used** points to a directory's policy file there. Fix either in a new GitHub pull request from a branch of the same repository, where **Policy files in this change** shows whether the new copy loads. Its check fails like every pull request's, in observe mode or enforced. Where the branch requires the check, someone who can bypass branch rules must merge.